`SCOPES` in `src/sentry-login.ts` of the Sentry autofix quickstart (anthropics/claude-quickstarts) holds the OAuth scopes that the login script asks Sentry for. It is narrower than what the Sentry MCP server advertises, and the script refuses a token that reports more. This acts as a second bound on what the vault credential can do. The first bound, the tool allow-list in `agent.yaml`, can drift in the Console, so the quickstart's design rules avoid relying on it alone.